A bicycle-repair chain has a booking assistant built on Claude, and its developer keeps a rambling notes file on how to quote repairs. Nobody has tried the notes against a real customer request, and the sections are in no particular order. Before he turns them into something reusable, he wants to know what standard to aim for.

On Claude Platform, the notes belong in an Agent Skill: instructions in a `SKILL.md` file with a name and description. Three qualities mark a good one. It is concise, it is well-structured, and it has been tested with real usage. The purpose of all three is that Claude can discover the Skill and then use it effectively. For the repair chain, that means cutting the rambling, ordering the sections clearly, and running actual quote requests through the Skill to see how Claude handles them.